Two routes exist for an admin who wants Cowork and Code sessions to have a built-in browser in Claude Desktop on third-party (3P), where model inference runs through an organization-configured provider. If the app is managed in the Enterprise Admin Console, the browser can be turned on from that console. The other route goes through the managed configuration and ends with a restart of Claude Desktop. The key to change, per Anthropic's Sep 17, 2026 changelog entry, is `builtinBrowserEnabled`, with the value `true`:

```json
"builtinBrowserEnabled": true
```